**Q: Some of our older `SKILL.md` files are messy: one has no YAML header at all, a few have CRLF line endings, and one description runs for paragraphs. Will Claude Managed Agents reject them when I mount the repo?**

None of those gets rejected, because the repository skill scanner is lenient about frontmatter, the YAML header holding `name` and `description`. A file without it is still announced to the agent, using the directory name as its name and an empty description. CRLF endings parse fine. A long description is flattened to one line and truncated past 2,000 characters.

Adding the missing description is worthwhile, since requests are matched against it. These rules cover `.claude/skills/<name>/SKILL.md` files on Anthropic-hosted (`anthropic_cloud`) environments in the `managed-agents-2026-04-01` beta.